**The 400 error for unsupported schema features**

A 400 error is what the Claude API returns when a schema sent for structured outputs includes an unsupported feature. Structured outputs make Claude's response follow a JSON schema passed in `output_config.format`, but some schema features aren't supported. A raw schema from a file, an OpenAPI spec or runtime code should be checked, and the unsupported features removed, before the request goes out.